Oneteam's connector for Claude handles forms and surveys on the Oneteam Employee Experience Platform. With the connector, Claude can list an organisation's forms, list its surveys and read submissions. The answers in those submissions are resolved to human-readable values. Among the connector's tools are `list_forms`, `list_surveys` and `get_form_submissions`.